Usage credits on Claude Team and seat-based Enterprise plans take over when a member's seat runs out of included usage. After an Owner or Primary Owner has enabled them, the member works in Claude or Claude Code as usual. On reaching the seat's usage limit and choosing to continue, the member's further consumption is tracked and billed at standard API pricing rates. Prices and plans are subject to change at Anthropic's discretion.